**How Claude Code finds the parts of a plugin**

Automatic discovery of a plugin's components in Claude Code depends on a conventional, standardized directory layout. Configuration comes from a manifest file at `.claude-plugin/plugin.json`, and the plugin's content is divided into components: commands, agents, skills and hooks. Paths stay portable when they are written with `${CLAUDE_PLUGIN_ROOT}`, and components can be loaded either explicitly or through auto-discovery. These five ideas are the "key concepts" listed in the overview of `plugin-structure`, a skill in the plugin-dev plugin of the anthropics/claude-plugins-official repository.